**How do I find where a Claude Code hook is actually defined?**

*A hook is listed in `/hooks`, and I remember that screen always telling me to edit settings.json. I looked there and couldn't find this one.*

Open the hook's detail screen in `/hooks` on Claude Code 2.1.281 or later. That version, released September 23, 2026, improved the detail screen to say what kind of hook it is and where to change it. Earlier, the screen always pointed at settings.json, which fits what you remember.

The same update reworded three notices in `/hooks`: the hooks-disabled, safe mode and managed-hooks-only notices each stated what was happening in one plain sentence. Use `claude --version` to check whether you have the newer screen.